**Q: "Session budget" and "task budget" sound like the same thing to me. Are they interchangeable on Claude Platform?**

They behave very differently. A session budget in Managed Agents is a hard dollar stop. Its amount is given in cents, so "500" means $5.

A task budget is advisory. Claude is shown the token budget and paces itself against it, but the budget steers the model and does not halt it. Because nothing forces a stop, you have to verify adherence yourself: run your own workload with the budget set and compare actual token spend against it.

Pick by goal. A session budget gives you an enforced ceiling without making tasks cheaper, while a task budget is the one that reduces per-task cost. Task budgets are in beta and not every current Claude model supports them.